Advertising and marketing teams, film and TV studios, and social media creators are the three audiences named for one of the video products on the Claude Marketplace. An advertising team, a TV studio and a creator making social content all fall within its stated user base. The product is OpenArt, which describes itself in its listing as an AI video agent platform.